Marisa runs a small translation team whose employer just moved everyone to Claude Desktop on third-party (3P), the mode that uses the organization's own inference provider. Months of terminology discussions live in her claude.ai account, and she has been pasting them over one at a time.

The **Import from Claude** wizard does this in bulk. Once her administrator has turned import on, she opens **Settings > Import & export** and clicks **Import…**. Step 1, **Chats**, offers two routes for claude.ai chats and projects. The recommended one is to sign in to claude.ai from inside the wizard, which pulls the history directly. The other is to download her export from claude.ai herself and choose that file in the wizard. On a Team or Enterprise workspace, both routes require an owner to have enabled member data export.